A doctoral candidate working through thesis drafts in his university's Claude account asked a friend whether anyone at the school could ever obtain what he typed and uploaded. His friend said no. The accurate answer for Claude for Education is more qualified. The Primary Owner, the person designated by the university's organization to manage accounts and their data, can request access to user data through data exports. Such an export may contain his conversations with Claude, the files he uploaded, and his usage patterns. The capability, called Primary Owner Data Exports, is disabled by default, so it is not available until the Primary Owner reaches out to Anthropic support to request and enable it. For questions about his own Claude for Education account, he can contact his university's administrators.